Turning on the `opentelemetry-0_33` Cargo feature makes the Anthropic Rust SDK (in beta) emit one OpenTelemetry span for each request to the Claude API. The spans go to the tracer provider that your own application registers. Enable the feature with Cargo:

```bash
cargo add anthropic --features opentelemetry-0_33
```

The setup is shown in the `telemetry` entry of the crate's reference at https://docs.rs/anthropic.